Creating new Azure keys at a car-wash chain takes a two-week approval, and the developer of its membership chatbot on Claude Platform already has a 256-bit `oct-HSM` key in a Premium vault. He would like to use that one.

An existing Azure Key Vault key can serve as Claude's customer-managed encryption key (CMEK), provided it is a supported type: 256-bit `oct-HSM`, or `RSA-HSM` or `RSA` at 3072 bits or larger. In place of the create step, he runs this in the Azure CLI or Cloud Shell, with his Anthropic organization ID in lowercase:

```bash
az keyvault key set-attributes \
  --vault-name <your-vault-name> \
  --name <your-key-name> \
  --ops wrapKey unwrapKey \
  --tags anthropic-org-<ORGANIZATION_UUID>=true
```

The command restricts the key to those two operations and overwrites the current version's tags. It grants nothing: he must still create Anthropic's service principal and assign it the **Key Vault Crypto Service Encryption User** role on the key.